**Q: Something shifted in our agent's output last week, and I'd love to line that up with our config changes. When I iterate over agent versions in Claude Managed Agents with Go, what can I read from each one?**

Each item from `client.Beta.Agents.Versions.ListAutoPaging` in the Anthropic Go SDK exposes a `Version` number and an `UpdatedAt` timestamp, and those two fields give you a timeline. The timestamp can be formatted with `version.UpdatedAt.Format(time.RFC3339)`, using Go's `time` package:

```go
iter := client.Beta.Agents.Versions.ListAutoPaging(ctx, agent.ID, anthropic.BetaAgentVersionListParams{})
for iter.Next() {
    version := iter.Current()
    fmt.Printf("v%d updated %s\n", version.Version, version.UpdatedAt.Format(time.RFC3339))
}
if err := iter.Err(); err != nil {
    panic(err)
}
```

An update that changes the agent adds a version, so you can compare these timestamps with the date when you first noticed the difference.